**Resource limits and command logs as added bash tool controls**

Resource limits cap the CPU, memory and disk available to the shell process that your application runs for the Claude API bash tool (`bash_20250124`). `ulimit` is one example of how to set them. They are meant as an addition to isolating the session in a container or virtual machine. A companion control is logging: record every command together with its output, so that you can later audit what ran in the session.